A wedding-venue booking platform wants one column in its operations console that says whether each action of its agent went ahead, waited, or was refused. The agent mixes built-in tools, an MCP calendar server, and custom tools that the application runs itself, so the developer expected to need three code paths.

One field covers all three. In Claude Managed Agents (beta), the `agent.tool_use`, `agent.mcp_tool_use`, and `agent.custom_tool_use` events each carry `evaluated_permission`, the outcome of the call's permission check. Its value is `"allow"`, `"ask"`, or `"deny"`, whichever permission policy applies to the tool. The Java and PHP SDKs call it `evaluatedPermission`; C# and Go use `EvaluatedPermission`.

Amazon Bedrock is the exception. There, an `agent.custom_tool_use` event includes `evaluated_permission` only if one of the agent's custom tools sets a `permission_policy`, so a console for a Bedrock deployment should allow for a missing value on those events.